"Will our proxy drop the connection?" asks the engineer behind a solar installer's design assistant. Its shading simulation needs several minutes, and she assumes a request to `claude-opus-5-6` must stay open throughout.

With async tools on the Claude Messages API, it doesn't. The application answers the simulation call with `status: "running"`, and Claude may then call the `wait` tool. That response has already returned by the time the application sees it. Holding the call just means not answering it for a while, and no connection is left open.

The hold stops at whichever of these happens first:

- A running call has a result to send.
- The user sends a message.
- The time limit passes, which is the smaller of `timeout_seconds` and `max_wait_seconds`.

Don't hold at all if no call is running or if the response also calls another tool.